**The 24-hour and 72-hour reporting deadlines**

A customer that experiences a security incident involving its Cyber Verification Program grant has 24 hours to report it to Anthropic. Where the matter is a suspected breach or suspected misuse of the grant, the limit is 72 hours. The customer can send the report through its Account team contact, which is one of the accepted routes. These two deadlines make up the program's Incident Reporting requirement, which binds organizations at all access levels as well as individual grant holders.